A school's deputy head, Tobias, asks his staff for feedback several times a term. Asking is only half the chore, because he then has to collect the answers in one program and make sense of them in another. He wants one place for both halves.

The Polly plugin in the Claude marketplace addresses both. According to its listing, Polly lets users create polls, surveys, recurring standups, live Q&A, team check-ins and other interactive experiences, then retrieve and analyze the results "without switching between tools." For Tobias the order of work would be the one the listing describes: first he creates a survey or a check-in for his staff in Claude, and afterwards he retrieves the results and analyzes them there too.